**`client.beta.messages.create` in the Anthropic Python SDK**

`client.beta.messages.create` is the method for Claude API requests that pass a `betas` argument, a list naming the beta features to enable. Requests without that argument use `client.messages.create`. A helper that serves both kinds of request can select the method from its keyword arguments, with `MODEL` holding the model name:

```python
def call(messages, **kw):
    create = client.beta.messages.create if "betas" in kw else client.messages.create
    return create(model=MODEL, max_tokens=2048, messages=messages, **kw)
```